**Which limit wins when several apply?**

Sofia belongs to two groups at her consultancy, one with a $200 weekly cap and one with $400. Her admin wants to know which number governs her, and how to grant her more for a crunch project.

For each period (daily, weekly, or monthly), the Claude apps gateway resolves a developer's effective spend cap in this order:

1. A per-user override
2. The most restrictive of their group caps, or the least restrictive if `admin.group_limit_mode: max` is set
3. The org default
4. Unlimited

With no override, Sofia's weekly cap is $200. Setting `admin.group_limit_mode: max` would make it $400. For her project alone, the admin can create a weekly cap with `scope.type` set to `user`, which comes first in the order and takes precedence over both group caps and the org default.